Everyone in Dana's marketing agency has the same AI tools, yet two account teams try them on new work every week and a third never opens them. Dana has limited time and can't tell where to spend it.

The AI fluency ecosystem in Claude Academy's tutorial "Building AI-fluent organizations" offers a place to look: mindsets. Mindsets are what people believe about AI, meaning what it can and can't do and what place it has in their work. They shape whether people experiment at all, so understanding an organization's mindsets tells a leader where to focus effort.

Dana can find out what the third team believes AI is able to do and where they think it belongs in their jobs, then compare that with the teams that experiment. The differences show her where her attention should go.